**Matching an MCP toolset to its gateway on a Bedrock agent**

To find which server an MCP toolset draws on, compare names in the Create Agent response of Claude Managed Agents on Amazon Bedrock (beta). A sample response lists a server reached through an Amazon Bedrock AgentCore gateway in `mcp_servers`:

```json
{
  "gateway_arn": "arn:aws:bedrock-agentcore:us-east-1:111122223333:gateway/example-gateway-a1b2c3d4e5",
  "name": "example-mcp",
  "type": "aws_agentcore_gateway"
}
```

In `tools`, the `mcp_toolset` entry has the same parts as the `agent_toolset_20260401` entry, namely `configs` and a filled-in `default_config` of `enabled` and `permission_policy`. It repeats `example-mcp` in one extra field, `mcp_server_name`.